**Are the scroll keys in Claude Code fullscreen hardcoded? I want a full-page jump on my own key.**

They aren't fixed. In Claude Code's fullscreen rendering, which is a research preview, the scrolling shortcuts are named actions that you can rebind. One example is `scroll:bottom`, the action that jumps to the latest message, which is worth rebinding on a MacBook keyboard because `Ctrl+End` doesn't reach Claude Code there.

The set of scroll actions is also larger than the default shortcuts suggest. It includes half-page and full-page variants that ship without any default binding, so those do nothing from the keyboard until you assign a key or chord to them. A full-page variant is the one to bind for what you describe.